`client.messages.create` in the Python SDK takes this form once a request that had thinking off is migrated to Claude Sonnet 5.6:

```python
client.messages.create(
    model="claude-sonnet-5-6",
    max_tokens=20000,
    thinking={"type": "adaptive"},
    output_config={"effort": "low"},
    messages=[{"role": "user", "content": "..."}],
)
```

Besides the model ID, three values differ from the original Messages API call. `max_tokens` was 4096 and is now 20000, leaving room for thinking. Effort was `"high"` and is now `"low"`. The thinking type, formerly a thinking-off value, is now `"adaptive"`, the mode in which the model decides how much to think.